**Q: What does a Managed Agents agent actually see of the skills in my mounted GitHub repo? The whole text up front?**

Up front it gets three things per discovered skill: the name, the description, and the path in the sandbox. In Claude Managed Agents (beta), these come from a scan of the repository's root `.claude/skills` directory at session start. The full content is read later. Once a task matches a skill, the agent opens that skill's `SKILL.md`, the instruction file that defines it, along with any scripts and resources shipped with the skill. A `release-process` skill that bundles `scripts/run_checks.sh`, for example, is announced by name, description, and path, and the agent reads it when release work comes up.